Whether a change-of-control clause is triggered by a particular deal turns on several questions. Is the transaction a stock sale, an asset sale or a merger, each with different triggers? Does the contract tie "change of control" to majority ownership, to board control or to something else? Does a carve-out cover this transaction type? In Anthropic's corporate-legal plugin (`claude-for-legal` repository), the `ai-tool-handoff` skill asks these of every provision flagged by Luminance or Kira. It names the step the judgment layer, says the tool cannot do it, and sends the results to diligence findings in house format.